**Q: Steps for a bot that auto-joins a Zoom call and records it?**

The Zoom plugin's meeting-bots guide gives a chain of skills for this request. First, zoom-rest-api fetches meeting metadata and mints the OBF or ZAK join token. Next, meeting-sdk/linux joins visibly and captures raw media. Webhooks are an optional last stage for Zoom's own cloud recordings:

```text
zoom-rest-api
  -> fetch meeting metadata
  -> mint OBF/ZAK token
meeting-sdk/linux
  -> join as visible participant
  -> StartRawRecording()
  -> subscribe audio/video delegates
  -> write PCM/YUV or send to downstream pipeline
optional zoom-webhooks + zoom-rest-api
  -> receive recording.completed
  -> download Zoom-managed cloud recording assets
```

PCM is the raw audio and YUV is the raw video.